**Two questions that a spec table leaves open**

Figures such as a 1M-token context window or 128K tokens of maximum output describe the limits of Claude Mythos 5.1, a model open only to organizations verified through Anthropic's verification programs. They do not answer what the safety evaluations of the model were, or which decisions were made about deploying it. Those two subjects, safety evaluations and deployment decisions, are covered for Claude Mythos 5.1 and Claude Fable 5.1 alike in their system card: https://www.anthropic.com/claude-fable-5-1-mythos-5-1-system-card.